Reconstructing what a Claude Code workflow run did from OpenTelemetry (OTel) data relies on two attributes carried by telemetry from agents the workflow spawned: `workflow.run_id` and `workflow.name`. Steering how many agents Claude generally uses in dynamic workflows (small, medium or large) is done in `/config`, and the choice acts as guidance without being enforced as a cap. Claude Code 2.1.202 introduced the attributes and that setting, named "Dynamic workflow size".